A commit made through Claude Code might end with a `Co-Authored-By` trailer that nobody asked for. The explanation can be that Claude Code supplies extra context during a session. It adds attribution lines for commits and pull requests, CLAUDE.md files, output style instructions, and notices when a previously edited file has changed on disk. A rule the user did not write may have arrived this way, through a system reminder.